The alerting rules at a bike-share maintenance company sort agent failures by keywords in the error text. A failure arrives as `model_request_failed_error` the same afternoon a colleague changed the workspace's allowed geographies, but no geography name appears in the message, so the rules file it under "unknown".

In Claude Managed Agents (beta, header `managed-agents-2026-04-01`), a session with async tools (set by the `async_tools` field) can report this event on its stream when the workspace doesn't allow the session's inference geography. The error's message doesn't name the geography, so matching on a geography name can't catch it. Other failed model requests use the same error type, which makes it worth comparing the session's geography with what the workspace allows.

If that is the cause, allow the geography again and then send a message, a `user.message` event, to the session.